The `new` subcommand of the matter-workspace skill, in the privacy-legal plugin of Anthropic's claude-for-legal repository, finishes its intake interview by creating three files in `matters/<slug>/`. It writes `matter.md` from a template, seeds `history.md` with a single "Opened" entry and creates an empty `notes.md`. The skill tells Claude not to auto-switch to the new matter and to ask this question instead:

```
Want to switch to `<slug>` now? (`/privacy-legal:matter-workspace switch <slug>`)
```